# Porting sheet: Claude Tag Bundle plugin updates across client languages

A team that moves its Claude Tag tooling from one language to another needs the spelling differences and the behavior that stays constant. The Claude Tag API is in beta (header `experimental-claude-tag-2026-10-21`) for Claude Enterprise organizations. A Bundle's plugins sit in a single list field.

## What differs by client

| Client | Field name | Value that clears the list |
| --- | --- | --- |
| JSON body | `plugin_ids` | `[]` |
| Java | `pluginIds` | `List.of()` |
| C# | `PluginIds` | `[]` |
| PHP | `pluginIDs` | `[]` |
| Go | `PluginIDs` | `[]string{}` |

The CLI clears the list with `--plugin-id '[]'`. Watch the capitalization: Java and C# end in `Ids`, while PHP and Go end in `IDs`.

## What is the same everywhere

**Finding IDs.** The Plugins API lists your organization's plugin IDs with pagination, so the port needs paging logic. Organizations with HIPAA readiness enabled can't use that API.

**Replacement.** Update Bundle Plugins treats a list of IDs as the full new list. Repeats are ignored, and omitted plugins are removed, sometimes with no way to add them back. An empty list or `null` clears everything. Leaving the field out changes nothing, so a ported "clear" function should send the empty value explicitly:

```json
{"plugin_ids": []}
```

**Strict body.** Any field besides `plugin_ids` returns `400`.

**Order.** Sorting the IDs doesn't rearrange what the Bundle holds. If it holds A then B and you send C, B, A, the result is A, B, C: kept plugins stay in place, and additions are appended in the order sent.

**Timing.** Test in a session started after the update. One that was already running won't gain an added plugin and might retain a removed one.